A firmware engineer named Tomas is reviewing the network stack of a device and asks what kinds of ordering mistakes he should expect an audit to look for.

In the Claude Security plugin for Claude Code, the attack-surface-analysis skill's early reachability audit checks three shapes of state-ordering gap, meaning cases where a message is processed earlier than the protocol permits:

- **Missing state guard**: a handler can be dispatched in states where its message is not valid, and nothing checks.
- **Parse before state check**: a guard exists, but the body is parsed, decompressed, or verified before it runs.
- **Out-of-order and repeated transitions**: transition messages are accepted in a forbidden order, or again where the transition is permitted only once.

The audit's report counts state-ordering findings by these shapes, so Tomas would see a number for each.